A developer assembling a request that irreversibly deletes a file through the Claude API's Compliance API has two listed headers to consider. One is a string that isn't marked optional, and the other is an optional string. For the Delete file endpoint, `DELETE /v1/compliance/apps/chats/files/{claude_file_id}`, the first of these is `anthropic-version` and the second is `x-api-key`.